# Quiz: predict what the Anthropic Go SDK v2 does

Version 2 of the Anthropic Go SDK uses Claude API version `2026-10-21`, and each client holds one credential. Its credential options are `option.WithAPIKey`, `option.WithAuthToken`, `option.WithConfig`, `option.WithProfile` and `option.WithFederationTokenProvider`.

**1. Which credential does this client send?**

```go
client := anthropic.NewClient(
	option.WithAPIKey(apiKey),
	option.WithProfile("work"),
)
```

It sends neither, because every request it makes fails. Under v1 the API key went out and a warning was logged. Choose one option, for example `anthropic.NewClient(option.WithAPIKey(apiKey))`.

**2. A program passes `option.WithAPIKey(apiKey)` and the result of `anthropic.DefaultClientOptions()` to `anthropic.NewClient`, on a machine where `ANTHROPIC_AUTH_TOKEN` is set. How many credentials did it pass?**

Two. The token that `DefaultClientOptions()` finds in the environment counts as passed by the program, so every request fails. `NewClient` applies those defaults itself, and their result should not be passed to it.

**3. A client was built with an API key. Is anything missing from this call?**

```go
client.Messages.New(ctx, params, option.WithAuthToken(token))
```

Nothing is missing. A credential option on a request replaces the client's credential for that request, so `option.WithHeaderDel("X-Api-Key")` is no longer needed beside it. The C# SDK v13 made a similar change: `AuthToken = token` in a `WithOptions` modifier needs no `ApiKey = null`, although the C# cloud platform clients ignore an `ApiKey` or `AuthToken` set there.

**4. How does `option.WithConfigQuiet` differ from `option.WithConfig`?**

In v2 the two behave alike. The quiet variant existed to suppress the v1 warning from question 1. That warning is gone, and `option.WithConfigQuiet` is deprecated.